**Claude apps gateway sign-in for Claude Code**

The Claude apps gateway is a self-hosted gateway that an organization can run for its developers. Where one is in place, developers sign in to Claude Code with corporate SSO (single sign-on). They have two entry points for that sign-in: the `/login` command in Claude Code, or VS Code. This route applies only if the organization runs such a gateway.